**When would I actually need a script to generate headers for an MCP server instead of writing them in the config?**

A `headersHelper` script earns its place when header values can't be fixed ahead of time. In a Claude Code plugin, `headersHelper` is a field in the MCP server configuration that points to a script, and the script prints the headers as JSON. The MCP authentication reference in the plugin-dev toolkit (part of its mcp-integration skill, in anthropics/claude-plugins-official) names four use cases:

- short-lived tokens that need refresh
- tokens with HMAC signatures
- time-based authentication
- dynamic tenant or workspace selection

The configuration looks like this:

```json
{
  "api": {
    "type": "sse",
    "url": "https://api.example.com",
    "headersHelper": "${CLAUDE_PLUGIN_ROOT}/scripts/get-headers.sh"
  }
}
```